**Saw the deprecation notice on Archive Tunnel. Is my integration already broken?**

No. An existing integration that calls the beta Admin API endpoint `POST /v1/organizations/tunnels/{tunnel_id}/archive` continues to work when it sends the `mcp-tunnels-2026-05-19` value in the `anthropic-beta` header and holds the `org:manage_tunnels` scope.

That support lasts only for the migration window. When the window is over, the endpoint will be removed. The replacement for managing MCP tunnels is `/v1/tunnels` on the Claude API, and both the header and the scope change with it: `anthropic-beta: mcp-tunnels-2026-06-22` and a WIF token carrying `workspace:manage_tunnels`.